Drifted settings should be fixed while the old certificate authority (CA) is still stored, if you are replacing one that setup created for a Claude Enterprise MCP tunnel. Docker Compose users compare `.env` and the `setup` service with the reference deployment; only their own values, forward proxy lines and a `COMPOSE_PROJECT_NAME` line may differ. Helm users open `values.yaml` (Argo CD users, the Application) and confirm a value for `tunnel.domain`, anything other than `true` for `setup.skip`, and a `certificates` block whose sole entry is `setupTokenSecret`, pointing at the `tunnel-setup` Secret.